Owen volunteers as webmaster for a chess club whose site is plain HTML with no build step. He wants members to join the weekly video meeting from the site.

The Zoom Meeting SDK for Web can load from a CDN, as the Zoom plugin's zoom-meeting-sdk-web skill shows. Five vendor scripts are required for both views, followed by one view script:

```html
<script src="https://source.zoom.us/{VERSION}/lib/vendor/react.min.js"></script>
<script src="https://source.zoom.us/{VERSION}/lib/vendor/react-dom.min.js"></script>
<script src="https://source.zoom.us/{VERSION}/lib/vendor/redux.min.js"></script>
<script src="https://source.zoom.us/{VERSION}/lib/vendor/redux-thunk.min.js"></script>
<script src="https://source.zoom.us/{VERSION}/lib/vendor/lodash.min.js"></script>

<!-- Client View -->
<script src="https://source.zoom.us/zoom-meeting-{VERSION}.min.js"></script>

<!-- OR Component View -->
<script src="https://source.zoom.us/zoom-meeting-embedded-{VERSION}.min.js"></script>
```

Client View fills the whole page, while Component View embeds in a container. Owen keeps one of the last two lines and replaces `{VERSION}` everywhere with the latest version of `@zoom/meetingsdk` on npm, for example `3.11.0`.